# Questions and answers on Anthropic's teaching philosophy

**Where did Anthropic explain its thinking on AI education?**
The explanation appears in "Anthropic's approach to teaching and learning AI," a post dated August 20, 2026. It covers the reasons for launching Claude Academy and the influence of Anthropic's own teaching and learning practices on it.

**What is Claude Academy meant to do?**
It gives users the educational tools to learn how to use AI effectively. Anthropic's stated aim is to scale AI instruction to millions of learners worldwide.

**Does it only teach Claude?**
It does not. Claude Academy offers learning about how to use Claude, and it also offers product- and model-agnostic learning on how AI works and how to work with it. All of the materials are designed to be broadly accessible.

**Which principles guide its design?**
Anthropic names five: AI education should increase human agency; mindsets matter; safe and effective AI use extends far beyond the interactions someone has with AI; learning takes effort; and once you learn to use AI, it can supercharge your learning on any topic.

**What does "ever-boarding" mean?**
The word is Anthropic's name for always-on onboarding, a variety of programs offered to employees after initial onboarding ends. They explore AI's capabilities and limitations in depth, along with evidence-based practices for working on human-agent teams. Continuous learning is an expectation for every role, Anthropic says, because the field moves so fast.

**What results does Anthropic report among its own staff?**
Anthropic says that employees who become AI fluent take on projects with expanded scope, form teams flexibly around real problems, and learn from company experts at scale. It describes AI fluency as the foundation required to have impact.